**Q: I just type a request into Claude Code and wait for it to finish. A colleague told me that's already a kind of loop. Is she right?**

She is. The Claude Code team's June 2026 loop taxonomy calls this a turn-based loop. Your prompt triggers it, and it stops when Claude judges that it has completed the task or needs additional context from you. The team considers it the best fit for shorter tasks that are not part of a regular process or schedule. To manage usage in a turn-based loop, the team suggests writing specific prompts and improving verification with skills, so that the work takes fewer turns.